**Beginner question: the Claude API tells me how many tokens were written to the prompt cache, but can I see which lifetime they were written with?**

You can. `cache_creation_input_tokens` in the response's `usage` object is the total written to cache on that request, and `usage.cache_creation` splits that total by TTL (time to live, how long a cache entry lasts). It has two fields: `ephemeral_5m_input_tokens` for 5-minute writes and `ephemeral_1h_input_tokens` for 1-hour writes. The split is useful when writes appear that you can't account for. For instance, server tools such as web search add a 5-minute write after tool results when the request already uses caching, and those tokens land in `ephemeral_5m_input_tokens`.